Whether social content resonates can be read from likes, comments and shares added together and divided by the number of unique users who saw it. That ratio is engagement rate, and its denominator is reach. Shares alone over reach give share/repost rate, a measure of virality and advocacy. Link clicks are instead divided by impressions, the number of times content was displayed, to give click-through rate. The marketing plugin in Anthropic's knowledge-work-plugins repository defines these terms in its performance-report skill.